**Before we add CARTO to Claude, I'd like to know what it exposes on the management side. Are there tools for things like users, connections and tokens?**

Yes, the CARTO listing in the Claude marketplace includes ten administration and management tools. Six share the `manage_` prefix: `manage_users`, `manage_connections`, `manage_api_access_tokens`, `manage_oauth_clients`, `manage_named_sources` and `manage_data_observatory_subscriptions`. The remaining four are `admin_carto`, `get_workspace_info`, `organize_projects` and `delete`. Users, connections and API access tokens each have a tool named for them. On the question of what Claude may do through the CARTO MCP Server, CARTO's listing states that Claude operates with the user's existing permissions and that actions are logged and attributable to the user.